Streaming can, in some cases, make it possible for a Claude support chatbot to use more advanced models that have higher base latencies. The reason lies in how the reply is shown: users receive it progressively, and that progressive display mitigates the impact of longer processing times. The qualifier "in some cases" matters, because streaming is not presented as making such models practical in every deployment.